Capital letters make no difference, but extra characters do, when you name someone to try a pre-launch Linked billing app on Claude Platform (beta). For an account registered as `name@example.com`, typing `Name@Example.com` matches, while the plus-addressed `name+test@example.com` doesn't. The entry in the **Test users** list has to be the exact email address of that person's Claude account, apart from case.